Small gyms that use a workout-plan builder didn't pass the vendor's eligibility check, so their requests to models covered by the Platform Zero Data Retention terms shouldn't get zero data retention (ZDR). The product runs on Claude Models on Google Cloud (Google managed), where two routes exist.

The first is a new project. Set it up to meet the 30-day data retention requirement of the models that it uses, ask the Anthropic account team to keep ZDR off it, and leave it unlinked in the Verification Portal until they confirm.

The second is open only before the terms are accepted: ask the account team to keep ZDR off an already linked project that these requests use. The whole project must then meet the same retention requirement, and acceptance waits for the team's confirmation.